A customer who has paid late repeatedly receives a firm reminder, while one who pays reliably receives a gentle one. Bringing in invoices from more ledgers and payment processors does not alter how payers are scored, so this split holds as the set of invoice sources grows. Anthropic's Small Business plugin sets out the rule in its invoice-chase skill.